**Tunnel OAuth configuration** holds values that auto-connect ignores. Auto-connect is Claude's name for Enterprise Managed Auth, which connects users on Claude Team and Enterprise plans to an MCP connector without OAuth consent. For a server behind an MCP tunnel, the tunnel URLs have to appear in the metadata you publish instead. First route your authorization server through the tunnel, then publish split metadata that contains the tunnel URLs. Write those URLs in lowercase and leave out any port.